The processing queue limit of Claude's Message Batches API caps how many batch requests can be waiting at the same time: 200,000 on the Start tier, 300,000 on the Build tier, and 500,000 on the Scale tier. A batch request is one part of a Message Batch, and each one counts individually toward the cap. It stays in the queue until the model has successfully processed it. The limit is shared across all models.